**Q: Our books are in Bexio and we hold crypto on several chains and exchanges. A colleague told me Breezing can pull all of that in, value it and post the entries to Bexio. Is she right?**

She is right about what the software does, provided your chains and exchanges are among those Breezing supports. According to its Claude marketplace listing, Breezing, a crypto accounting product, imports transactions from more than 70 blockchains and exchanges. It prices them in your base currency, computes cost basis and net gain or loss, and then books journals to your accounting platform. The listing names three platforms for those journals: Xero, QuickBooks Online and Bexio.